Claude Code API keys are tied to their owner's membership on Claude Platform. Claude Code mints one per user at sign-in, in the organization's Claude Code workspace. If the owner is removed from that workspace, or from the organization, the key stops working. A workspace key behaves differently: the removal of its owner does not make it stop working.